After an update syncs from Git, the members of an organization don't necessarily get it at once. For organization-owned plugins, the update can be held for its content scan while everyone stays on their current version. Anthropic announced this behavior on December 18, 2026, and said that it would reach organizations gradually. Any script built on the Plugins API that reports the newest version as the one being served should be revised.